Claude for Outlook is installed for personal use from its listing on Microsoft AppSource (https://marketplace.microsoft.com/en-us/product/office/WA200010724?tab=Overview). Select "Get it now" on the listing. Next, open Outlook, open or select an email, select the Claude button, and sign in with your Claude account. The add-in may not appear right away in desktop Outlook, so restart Outlook if the Claude button is missing. A Microsoft 365 administrator may need to let you install store add-ins.